**Which Go package has the tool constructor?**

*I imported `github.com/anthropics/anthropic-sdk-go/v2`. Is that all I need to define tools for automatic execution?*

Add a second import, `github.com/anthropics/anthropic-sdk-go/v2/toolrunner`. In the Claude Go SDK, tools for the tool runner (the beta feature that runs tools when Claude calls them) are built with `toolrunner.NewBetaToolFromJSONSchema`. Its three arguments are the name, the description and the handler function. It returns two values, the tool and an error, and you should check that error before using the tool.

```go
type CalculateSumInput struct {
	A int `json:"a" jsonschema:"required,description=First number"`
	B int `json:"b" jsonschema:"required,description=Second number"`
}

calculateSum, err := toolrunner.NewBetaToolFromJSONSchema(
	"calculate_sum",
	"Add two numbers together.",
	func(ctx context.Context, input CalculateSumInput) (anthropic.BetaToolResultBlockParamContentUnion, error) {
		return anthropic.BetaToolResultBlockParamContentUnion{
			OfText: &anthropic.BetaTextBlockParam{Text: fmt.Sprintf("%d", input.A+input.B)},
		}, nil
	},
)
if err != nil {
	log.Fatal(err)
}
```